Two colleagues at a design agency compared setups and got opposite results from the same pair of models. Amara's Claude Code accepted Sonnet 5.5 as the model advising Opus 4.8, while Felix's copy said it was less capable and would not activate.

A version difference explains it. Claude Code attaches an advisor model to the main model's requests only when the advisor doesn't rank below the main model, and before v2.1.287 it ranked several pairings differently. Those older versions showed the less-capable note for a Sonnet 5.5 advisor with an Opus 4.7 or Opus 4.8 main model, a pairing Claude Code now accepts.

The change also ran the other way. Versions before v2.1.287 attached some advisors that now produce the note, such as an Opus 4.8 advisor with a Sonnet 5.5 main model. Felix gets Amara's behavior on v2.1.287 or later.